**Declarative file inputs in the Model Context Protocol**

An MCP (Model Context Protocol) server sometimes needs a file that only the user has, such as a document to summarize. The charter of the MCP File Uploads Working Group, first dated 2026-04-23, describes how servers cope with this: they write prose instructions asking for a base64 string or a local path. Two harms follow. The user experience is inconsistent, and end users are left to deal with encoding details themselves.

The working group exists to fix this by defining how MCP tools and elicitation requests declare that an input is a file. Given such a declaration, a host can show a native file picker and pass the content that the user selected on to the server.

The intended solution is deliberately small: a minimal mechanism at the schema level for declaring file inputs, plus the wire format that delivers them. The work is anchored on SEP-2356, "Declarative file inputs". A SEP is a proposal to change the MCP specification, and the charter, last changed on 2026-10-21, lists this one as Draft. It is therefore a proposal and not an accepted part of the specification.

Specification work within the group's scope takes the form of SEPs that define three things:

1. Declarative file input descriptors, placed on tool input schemas and on elicitation request schemas.
2. The wire encoding for file content.
3. The handling requirements that hosts must meet.

These three items follow the path of a file. The server declares the need in a schema, the host handles the user's selection, and the encoded content travels to the server.